A vice president at an investment bank wants proof that a forecast's calculations work before quoting its numbers. Anthropic's 3-statement-model skill, found in the model-builder plugin of the anthropics/financial-services repository, lists six formula integrity checks to run before relying on template outputs:

- Trace precedents: select a formula cell, then Formulas → Trace Precedents, to verify it references the correct inputs.
- Trace dependents: verify that key inputs flow to the expected output cells.
- Evaluate formula: step through complex calculations with Formulas → Evaluate Formula.
- Check for hardcodes: projection formulas should reference assumptions and should not contain hardcoded values.
- Test with known values: enter simple test values and confirm the expected results.
- Cross-tab consistency: ensure the same formula logic applies across all projection periods.